**When an automatically raised spend limit gets rolled back, what does the member end up with? I'm reading it through Terraform.**

Look at `items.auto_raise.reverts_to` in the `anthropic_beta_effective_spend_limits` data source of the Anthropic Terraform provider. It describes what the revert does and has two variants.

The `amount` variant restores the per-user limit the member had before the raise. That earlier figure is in `reverts_to.amount.amount`, a non-negative integer decimal string in the minor unit of the limit's `currency`.

With the `inherited` variant, the revert removes this limit, so an inherited limit applies to the member again.